Which settings does the container need? That was the question from the operations engineer packaging a Java service that writes walking-tour narration. The team uses the Google managed offering of Claude on Google Cloud and wanted the project and region kept out of the code.

The matching class in the Anthropic Java SDK is `VertexBackend`, the backend for Claude Models on Google Cloud (Google managed). It comes from `com.anthropic:anthropic-java-vertex`, added next to `anthropic-java`. `VertexBackend.fromEnv()` reads two environment variables, `CLOUD_ML_REGION` and `ANTHROPIC_VERTEX_PROJECT_ID`, and it uses Application Default Credentials. The engineer sets those two variables and makes the credentials available, and the developer writes:

```java
AnthropicClient client = AnthropicOkHttpClient.builder()
    .backend(VertexBackend.fromEnv())
    .build();
```

`VertexBackend.builder()` is available too. The Anthropic managed offering on Google Cloud uses a different class, the beta `GoogleCloudBackend`, which reads different variables.